**Our Claude Managed Agents session is stuck waiting for someone to okay a tool call, and I live in a terminal. Which command gets me in?**

Use `ant beta:sessions connect`. The command was added to the `ant` CLI in version 1.32.0 on September 10, 2026, so check that your install is at least that recent. It attaches your terminal to a Claude Managed Agents session. Once attached, you can allow or deny any tool call that is waiting for approval, which is what unblocks your stuck session. The same connection lets you follow the session live and send it messages, so you can also tell the agent why you denied a call or what to try next.